**The `m365_tool` attribute**

`m365_tool` is an attribute of the `builtin_m365_call` event, which Claude Desktop on 3P sends to an OTLP collector for each approved call to the local Microsoft 365 connector. It holds the name of the tool that was called, such as `outlook_email_search`. The event does not include the tool's arguments or the text of its result. That remains true for any value of the `otlpContentCapture` configuration key.